If any name besides the new one appears when you list the connect token Secrets in use, the cleanup after a token leak has to stop there. On a Claude Enterprise MCP tunnel installed with Helm, where you store the token yourself, the old Secret can be deleted once the new name alone is printed, and the `mcp-tunnel` Secret stays in place. This command produces the list from each gateway pod's `TUNNEL_TOKEN` reference (swap in your install name if it differs):

```bash
kubectl -n mcp-tunnel get pods -l app.kubernetes.io/instance=mcp-tunnel,app.kubernetes.io/component=gateway -o jsonpath='{..env[?(@.name=="TUNNEL_TOKEN")].valueFrom.secretKeyRef.name}'
```